**Session scope of Claude Code subagents**

Claude Code subagents work within a single session. A subagent is a specialized AI assistant that handles a side task in its own context window and returns a summary to the conversation that delegated to it. Having its own context window does not extend it across sessions. For work that spans several sessions, the Claude Code approach to look at is running agents in parallel.